The 404 error on reading a message, as seen by a platform offering Enterprise Frontier Safeguards (EFS), isn't fixed by a retry in two cases. The first concerns access tokens, which can't read a message in the organization that carries the platform's customer traffic. The second concerns workspaces: if a workspace is linked to a user profile, or was linked to one earlier, neither a key nor an access token can read a message from it.